The Zoom plugin's iOS Video SDK skill lists three prerequisites for a Zoom Video SDK app on iOS. The developer needs an iOS project with Video SDK binary integration, a backend service for token generation, and permissions handling for the camera and mic. The Zoom plugin is a partner-built Claude plugin in Anthropic's knowledge-work-plugins repository, and this skill is its guide to custom iOS video experiences.